# Five habits to unlearn when you manage history for Claude Fable 5.2

Code that builds its own Messages API `messages` array often carries shortcuts that cost it Claude Fable 5.2's `thinking` blocks. Each block holds reasoning tied to the `system` prompt, `tools` and messages before it, a link enforced by the prefix check.

**Habit 1: rewriting `system` or swapping `tools` when the task shifts.** Send a mid-conversation system message instead. It changes instructions or tools by adding to the conversation, so existing thinking blocks stay valid. Availability varies by platform, so check yours.

**Habit 2: slicing old messages out of the array to save space.** Let the server trim the context through compaction or context editing.

**Habit 3: silencing mismatch errors permanently.** Setting `prefix_mismatch_behavior` to `"drop_block"`, with the `thinking-binding-controls-2026-08-01` beta header, discards the affected blocks and carries on without their reasoning. It buys time while you fix the edit, but dropped blocks can raise output tokens. Where a mismatch can only be a bug, production should stay on the default, `"error"`.

**Habit 4: replaying saved transcripts under whichever account is handy.** The API drops Claude Fable 5.2 thinking blocks that another account produced. Record which account created each conversation, and replay it there or through a linked account.

**Habit 5: treating a successful retry on another model as a full continuation.** A client-side retry, a router switch or a classifier refusal fallback can land the conversation on a model that can't read Claude Fable 5.2's blocks. The API drops them and returns a normal response, with no charge for the dropped input tokens, but the new model works without that reasoning.